**Leaving a half-finished Docker Compose switch safely**

You tried to move a Claude Enterprise MCP tunnel host to a new connect token, the second tunnel client failed, and the fix will take time. The old tunnel client is still serving, but a restart would make it read the stored token, now the new one. Take the old token from your secrets manager and store it again in `data/connect-token`, using the same command as the **Store the new token** step, from the deployment directory:

```bash
(
  sudo -v && printf 'Connect token: ' && read -rs TOKEN; echo
  [ -n "$TOKEN" ] && printf %s "$TOKEN" |
    sudo install -m 0400 -o 65532 -g 65532 /dev/stdin data/connect-token &&
    sudo ls -l data/connect-token
)
```